Pricing history and a deposit invoice for a proposal can come from a ledger or a payments connector in Anthropic's Small Business plugin. Both are optional for `proposal-builder`, as are Apollo, Atlassian, Canva, DocuSign, Notion, Trello and Zoom, and without any connector the skill turns uploads into DOCX or PDF files. Grant and RFP writing with nothing connected relies on uploaded documents and web search through `grant-rfp-writer`, whose optional connectors are DocuSign, Calendar and Trello. The connected path of either skill opens with Google Drive or Microsoft 365.